**Q: After I export from my old machine and import on the new one, will my logins and MCP server env vars come along?**

No. When you export your data from Claude Desktop on third-party (3P) to move to a new device, these items stay on the old device:

- Sign-ins
- Connector tokens
- Saved provider API keys
- The values of environment variables for the local MCP servers that you added

For local MCP servers, the export, in Claude Desktop 4.23118.0 or later, contains the commands, arguments, and environment variable names, without the variables' values. The zip file isn't encrypted, and a password or API key written in an MCP server's arguments, a session, or a project file is copied as it is, so keep the file private.